When you connect an authorization server for Claude Tag's federated agent access, you can leave two values unset. A list of scope words goes in one of them: separate the words with spaces, omit quotes and backslashes, and keep everything within 256 characters. That field is **Scope**. The other accepts a single absolute URI of up to 256 characters that has no fragment and no spaces, and it is called **Resource**. Both formats reflect how the connection works today and could change.